The `memo` skill in Anthropic's legal-clinic plugin (anthropics/claude-for-legal) leaves the last two parts of an IRAC memo, Application and Conclusion, to the student. Application is a `[STUDENT ANALYSIS: ...]` block listing the facts that matter and state-specific questions, such as whether written notice or rent deposited in escrow is a procedural prerequisite. Conclusion is explicitly blank and holds only a prompt, shown here from the skill's example:

```
[STUDENT CONCLUSION: Based on your research and analysis above, what's the
likely outcome? How strong is this defense? What are the weaknesses?]
```